Some agent actions should not happen until a person has looked at them. Posting an incident summary to Slack is one case: the draft appears on screen, someone reviews and approves it, and then it is sent. In Claude Managed Agents, Anthropic's suite of APIs for hosted agents, the mechanism that holds sensitive steps for human approval is the permissions policy.